Someone who wants to read the Dev Container Feature that installs the Claude Code CLI will find it under `src/claude-code` in the anthropics/devcontainer-features repository on GitHub. Anyone looking for the automated tests that cover this feature should open a different directory in the same repository, the one named `test`.